# What the Model Context Protocol Covers

The Model Context Protocol (MCP) defines how servers supply context to AI applications. The name covers four projects, and each has its own job.

The **MCP Specification**, at modelcontextprotocol.io/specification/latest, sets out the implementation requirements that clients and servers must meet. The **MCP SDKs** implement the protocol in different programming languages. The **MCP development tools** help people build MCP servers and clients, and the MCP Inspector, at github.com/modelcontextprotocol/inspector, is one of them. Finally, the **MCP Reference Server Implementations**, kept at github.com/modelcontextprotocol/servers, are reference implementations of MCP servers.

The protocol has a narrow boundary. MCP is concerned solely with context exchange. It does not tell an AI application how to use its large language model (LLM), and it does not prescribe how the application manages context after receiving it. Two applications can obtain the same data from the same MCP server and handle it in different ways, because those choices belong to the applications and not to the protocol.

A developer who is new to MCP does not need to study every part in equal depth. The SDKs abstract away many concerns, so most developers will likely get the most from the data layer protocol, which is the part of the architecture that describes how MCP servers provide context to an AI application. For specific implementation details, the place to look is the documentation of the SDK for the programming language in use.